**Community wrapper or official package for Claude in PHP?**

*Last I checked, PHP developers had to hand-roll HTTP calls to the Claude API or trust somebody's side project. Is that still how it is, or does Anthropic maintain something itself?*

Anthropic maintains one. The Composer package `anthropic-ai/sdk` is the official Anthropic SDK for PHP, so you need neither a third-party wrapper nor your own request code. The install command adds two packages at once, the SDK and `guzzlehttp/guzzle`:

```bash
composer require "anthropic-ai/sdk" "guzzlehttp/guzzle"
```

Run it from your project directory. After that, the SDK's classes are available under the `Anthropic` namespace, starting with `Anthropic\Client`, the class that sends requests to the Claude API.